A roofer finishes a site visit with six phone photos, a voice memo recorded in the truck and no formal write-up. She wonders whether any of this is good enough to start a quote from.

The proposal-builder skill in Anthropic's Small Business plugin, kept in the anthropics/knowledge-work-plugins GitHub repository, is written for that case. Its discovery extraction reference covers discovery, meaning what the owner has gathered about a job before pricing it. The reference says discovery "arrives in whatever form the owner could capture between jobs" and that each form "is a normal input, not a degraded one." Call transcripts, voice memos, photos, drawings and RFPs (requests for proposal) all count.

In Claude Code, the plugin installs with:

```bash
claude plugin marketplace add anthropics/knowledge-work-plugins
claude plugin install small-business@knowledge-work-plugins
```